Same-device completion is a security requirement in Sign in with Claude, the Claude Platform Beta Service for logging users in with Claude. It applies whenever an app waits for the result of the sign-in, which is the case for desktop, mobile and CLI apps, among others. Such an app must have the sign-in completed on the device that runs it. If that is not done, someone else can be signed in as your user.